**Q: My team is on GitLab. Is there a way to have Claude Code do work in our pipelines, and is it stable yet?**

Yes. Claude Code for GitLab CI/CD is an integration that runs Claude Code's AI tasks inside isolated GitLab CI/CD jobs. When a job produces changes, the results are committed back through merge requests (MRs), GitLab's mechanism for proposing and reviewing changes.

On stability, the integration is currently in beta. Its features and functionality may change as the experience is refined, so expect that a job definition you write today may need adjusting later.